**What the OS identity broker is**

The OS identity broker used by Claude Desktop on 3P is the operating system's built-in Microsoft sign-in component. Its form depends on the platform. On Windows, the broker is Web Account Manager (WAM), which ships with Windows 10 and later. On macOS, two pieces supply it together: the Intune Company Portal app and the Microsoft Enterprise SSO plug-in.